`/reload-plugins` is the Claude Code session command that loads new plugin versions into a session that is already running. It is useful after auto-update, which updates the on-disk copies of plugins from marketplaces that have the setting turned on.

```text
/reload-plugins
```

Running it is optional: if you skip it, the updated versions load by the next time you start Claude Code.